Security reviews that work locally may not run in an SSH session of the Claude desktop app. Desktop does not always forward a plugin's hooks to the remote machine, and hooks are how the security-guidance plugin for Claude Code carries out its reviews. The fix is to install security-guidance on the remote host, meet its prerequisites there, and then begin a new session. When confirming that the reviews run, look for the plugin's log on the remote machine rather than on your own computer.